**Q: I'm on a Max plan. How can I tell what's actually eating my plan limits in Claude Code? Is it everything I do with Claude?**

Run `/usage` at the Claude Code prompt. Subscribers on Pro, Max, Ultra, Team, or Enterprise get a breakdown of what counts against their plan limits, in three parts: attribution, recommendations, and loops. Press `d` for the last 24 hours or `w` for the last 7 days.

It doesn't cover everything you do with Claude, though. Claude Code calculates these numbers from the session history stored on the machine you're using, and they're approximate. Work on a second laptop, or chats on claude.ai, won't show up in this breakdown.